**I'm new to this and a bit lost. When Claude helps someone design a skill, what is it actually supposed to ask them at the start?**

The skill-creator guide in the plugin-dev plugin (anthropics/claude-plugins-official) illustrates its first step, gathering concrete usage examples, with an image-editor skill. It lists four relevant questions:

- "What functionality should the image-editor skill support? Editing, rotating, anything else?"
- "Can you give some examples of how this skill would be used?"
- "I can imagine users asking for things like 'Remove the red-eye from this image' or 'Rotate this image'. Are there other ways you imagine this skill being used?"
- "What would a user say that should trigger this skill?"

Together they cover scope, real usage, suggested requests that the user can add to, and trigger wording.